Last year's capacity spreadsheet for a flight-delay notification writer has a single row labeled "Fable throughput." That row has worked while the service split its traffic between Claude Fable 5 and Claude Fable 5.1, and the developer plans to reuse it for the next model.

One row was enough because Claude Fable 5.1 and Claude Fable 5 share one rate limit. Claude Fable 5.2 doesn't draw on that shared limit. It has a rate limit of its own, so the number in the spreadsheet describes only the two older models.

Before production requests move from `claude-fable-5` to `claude-fable-5-2`, the developer should check the organization's rate limits for Claude Fable 5.2, add them as a second row, and compare them with the service's peak load on stormy travel days.